**Making Claude reply only to people who tag it**

To quiet a whole channel so that Claude speaks only after a person tags it, one setting has to change. The side effect matters for teams that use Claude Tag for meeting notes: Claude stops acting on the call recorder's transcript posts, and it resumes only once someone in the channel restores the setting. The change is to turn off Respond automatically for that channel.